**Timeline: one hour in the life of a message thread (beta)**

Message threads are a beta feature of the Claude API in which the server keeps a conversation. Without them, the Messages API is stateless: it remembers no earlier request, and `messages` must hold the full history every time. This illustrative timeline follows a recipe assistant that uses a thread.

**18:00.** The cook asks for a risotto recipe. The app starts a thread and writes the exchange to its own store as well.

**18:02.** The cook asks about a substitute for wine. Because the API holds the conversation, the request sends only the new message. The API stores the response.

**18:07.** Five minutes have passed since the last stored response. Threads are best-effort and short-lived, and this is the moment when the app should plan for expiry.

**18:25.** The cook returns from the stove with another question. The request fails with a 404 error, and `error.details.error_code` is `thread_not_found`. The app reads the whole conversation from its store, sends it again and starts a new thread. The cook gets an answer.

**18:25, inside the recovery code.** The app resends what it sent before, with the same `system` field, `tools` and messages. Those three parts should stay unchanged for the rest of a conversation. Editing them can cause a 400 error when `thinking` blocks are sent back to a model with preserved thinking.

**19:25.** If the new thread was last used at 18:25, the API has deleted it by now, because every thread is deleted no more than 1 hour after its last use. The app's own copy remains available for the next request.